A new logistics coordinator named Tomasz signs in to the Claude account his employer set up for him and wonders who is in charge of it. He uses it every day, so he assumes the account and its contents are his to control.

His company is on an Enterprise plan, which makes this a Claude for Work account. Claude for Work covers both Team and Enterprise plans. On these plans, the organization designates a Primary Owner, and that person manages each member's Work account together with all of the data associated with it.

The answer for Tomasz is that management of the account and its data sits with the Primary Owner his company has named. The role includes requesting data exports and, if necessary, removing a member's access.